**Checklist: changing a live session's agent when workflow runs exist**

Use this before calling `sessions.update()` on the `agent` of a Claude Managed Agents session (beta) whose agent has started dynamic workflow runs, the multi-thread jobs used for work with many pieces.

- [ ] **Count open runs, including paused ones.** Any open run makes the update return 400 with `workflow_run_open`.
- [ ] **Don't use `user.interrupt` to clear the way.** It ends no run, so the 400 remains. Sent during a budget pause, it also produces no second `workflow_run.status_idle`, because the runs are paused already.
- [ ] **Pick a way to close the runs.** Ask the agent in a `user.message` to stop them, or wait for every run's `workflow_run.status_ended`. If the session is `idle` with `budget_reached`, the message returns 400 until the budget is raised or removed.
- [ ] **Treat waiting on a paused run as unreliable.** It might not end by itself. Its lifetime might also keep passing, in which case it can end with `timeout_error`.
- [ ] **Accept an end that skips a resume.** A run that ends while paused sends `workflow_run.status_ended` with no `status_running` first. Mark both the run and its pause as over.
- [ ] **Expect `running` a little longer.** The agent usually takes a turn on the ending notice, and the session stays `running` through it. You may see a `requires_action` or `retries_exhausted` idle beforehand, and an interrupt or the budget can hold the notice back.
- [ ] **Send the update** once no run is open.

If the plan changes to archiving or deleting the session, follow the same steps to stop or outwait each run, then add one more condition: send the request when the session is `idle`.